Four jobs fall to a program that lets Claude keep working with slow tools: running such a tool in the background, answering Claude's calls to the wait tool, sending results that arrive late, and ending any call that the program stops. The tool runner in the Claude SDK can't take them on, as async tools are outside what it supports. Anthropic's tutorial therefore handles all four in a hand-written async tool loop that makes its own Messages API calls.